**The in-process MCP server and handler errors (Claude Agent SDK)**

The Claude Agent SDK's in-process MCP server hosts custom tools, the functions a developer defines for Claude to call with `@tool` in Python or `tool()` in TypeScript. One of its jobs is catching any exception that a tool's handler leaves uncaught and returning it as an error result. Because of this, a failing handler doesn't stop the agent loop. The way a handler reports an error decides what text Claude reads about the failure. It has no bearing on whether the query fails.